An input of `{"region": [100, 200, 400, 350]}` asks for a full-resolution look at part of the screen, `{"text": "Tab", "repeat": 4}` asks for four Tab presses, and `{"coordinate": [500, 400], "scroll_direction": "down", "scroll_amount": 3}` asks for three downward wheel clicks. They belong to the `zoom`, `key` and `scroll` members of Claude's `computer_toolset_20260801` toolset. Each reaches the application with an `id`, the member's `name` and `"toolset_name": "computer"`, wrapped in a `tool_use` block:

```json
{
  "type": "tool_use",
  "id": "toolu_01Kf7k2WpB4zQx6sC9dR3hTf",
  "name": "zoom",
  "toolset_name": "computer",
  "input": { "region": [100, 200, 400, 350] }
}
```